**Q: Coming from shell scripting, I'd guess that Claude Code slash commands let me pick out separate arguments with `$1`, `$2` and so on. Is that right?**

Yes. Positional placeholders `$1`, `$2`, `$3` and onward each capture an individual argument. The command-development skill of Anthropic's plugin-dev plugin shows this with a pull request review command:

```markdown
---
description: Review PR with priority and assignee
argument-hint: [pr-number] [priority] [assignee]
---

Review pull request #$1 with priority level $2.
After review, assign to $3 for follow-up.
```

Invoked as `/review-pr 123 high alice`, it puts 123 in `$1`, high in `$2` and alice in `$3`, so the prompt becomes:

```
Review pull request #123 with priority level high.
After review, assign to alice for follow-up.
```